**When an attestation expires, and where the date is kept**

A Security posture attestation lapses at the very start of its end date, 00:00 UTC, so it does not count on that day. A client that reads security posture results from the Claude Compliance API cannot compute this moment from the response, which includes the creation time `attested_at` but no end date. The client relies on the attestation's `state` to know whether it still holds. To see the date itself, where one was saved, look at the attestation activity, which carries it as `review_date`.